**Fix, delete, sync**

An MCP tunnel deployment in Claude Enterprise needs more than a retry when its sync stops during setup. The underlying error comes first: find it with `kubectl -n mcp-tunnel logs job/mcp-tunnel-setup` and apply its fix, which may include another setup run. Only then remove the leftovers, because that deletion takes the log with it. Finish by syncing, and repeat the sync once if it fails at once with the original message. This is the procedure for an Argo CD sync that fails at setup.